The `removal_started` flag comes with a `status.type` of `draining` in the Admin API, a value meaning that no workspace uses the bucket now but at least one did before. For a customer-owned Amazon S3 bucket in Enterprise Frontier Safeguards (beta), this field of `status` is `true` once a delete has begun. From then on, the Claude Console shows the bucket as **Deleting**.